# Briefing for maintainers: the e2e suite of the Claude Agent SDK for Python

**When it runs.** The end-to-end (e2e) tests in the `e2e-tests/` directory of anthropics/claude-agent-sdk-python start automatically through GitHub Actions when code is pushed to the `main` branch. A manual workflow dispatch also launches them. The workflow reads `ANTHROPIC_API_KEY` from GitHub Secrets.

**What it covers.** The directory's README lists six tests in `test_mcp_calculator.py`, which checks Model Context Protocol (MCP) integration using calculator tools.

| Test | Subject |
|---|---|
| `test_basic_addition` | Correct execution of the add tool |
| `test_division` | Division that yields decimal results |
| `test_square_root` | Square root calculations |
| `test_power` | Exponentiation |
| `test_multi_step_calculation` | Several tools used in sequence |
| `test_tool_permissions_enforced` | Correct working of the permission system |

**If tests time out.** The README's advice is to check that the API key is valid, that quota remains available on it, and that api.anthropic.com can be reached over the network.

**What additions should look like.** A new e2e test is expected to be decorated with `@pytest.mark.e2e` and to rely on the `api_key` fixture so that an API key is known to be available. Its prompts should stay simple to keep costs low. Checking mocked responses alone is not enough, because the test should verify that tools were really executed. Authors whose tests have special setup requirements should document them in the e2e-tests README.